**Seeing real names instead of `"custom"` in Claude Code cost data**

Placeholders reading `"custom"` or `"third-party"` can show up in Claude Code's OpenTelemetry metric `claude_code.cost.usage` where you expected the name of a subagent, skill, plugin, MCP (Model Context Protocol) server, or MCP tool. The affected attributes are `agent.name`, `skill.name`, `plugin.name`, `mcp_server.name`, and `mcp_tool.name`. One environment variable puts the actual names in all five:

```bash
export OTEL_LOG_TOOL_DETAILS=1
claude
```